**`Anthropic::BetaRefusalFallbackMiddleware` in the Ruby Claude SDK**

`Anthropic::BetaRefusalFallbackMiddleware` handles client-side refusal fallback (beta) in Ruby, retrying refused requests with the entries of a fallback list. Create the state as shown, then pass `request_options: {fallback_state: state}` on the call:

```ruby
state = Anthropic::BetaFallbackState.new
```

A non-streaming retry that returns an error causes the next entry to run. Should the final entry fail, the caller receives the refusal.